**Meeting minutes: should the invoice-matching agent move to a lower-priced Claude model?**

*Present: Ines (engineering lead), Kofi (backend), Mei (product).*

**1. The proposal.** Kofi suggested switching the agent's Claude API calls to a model with a lower per-token price. Ines objected to the unit of comparison. The number that counts is cost per completed task, here one correctly matched invoice. When a cheaper model gets a match wrong, the company pays for that attempt's tokens, pays again for the retry, and then absorbs whatever the wrong match costs downstream.

**2. The opposite possibility.** Mei asked whether a pricier model could ever win on cost. Ines said it can: a model with a higher sticker price lowers total spend if it finishes the same job in fewer turns. The group agreed that any comparison will show cost and output quality side by side.

**3. Timing.** Model choice is a tradeoff lever, one of four that exchange intelligence for savings. The others are budgets, effort and multi-model architectures. Each changes what the model can do, and overshooting loses quality. Ines pointed out that the team has not finished the free wins, the levers such as prompt caching that lower the bill without lowering quality, and those come first.

**4. Method.** The team already has an eval, a set of outcome checks for matched invoices. With it, the work becomes a hillclimb: one lever is changed, the result is scored against the eval, and the change is kept or reverted. Kofi had hoped to lower effort in the same release as the model switch. That was rejected, because two levers would move at once.

**Actions.** Kofi finishes the free wins. Afterwards he tests the model switch alone against the eval and reports cost per matched invoice with the quality score.